Encryption and decryption with the KMS key of an Enterprise Frontier Safeguards (EFS) customer-held bucket have to pass through Amazon S3 when Anthropic's ingest, read or maintenance role is acting. Their grants on that key, the `RetentionKey` resource, hold only if `kms:ViaService` equals `s3.${AWS::Region}.${AWS::URLSuffix}`. Ingest and maintenance receive both `kms:GenerateDataKey` and `kms:Decrypt`, whereas read is given `kms:Decrypt` and nothing more. In the CloudFormation template the statements are `EncryptThroughS3` for ingest, `EncryptAndDecryptThroughS3` for maintenance and `DecryptThroughS3` for read.